From C to B+ within two months is the improvement one AP Calculus student reported, crediting the breakdown of each step and the explanation of why each part is done. A physics student, in a separate account, scored 62% on a first midterm and later reached a B average. Both were users of Solvely, and their individual results appear in Anthropic's case study of that Claude-powered learning platform.